Starting Claude Code with an initial prompt may leave that prompt waiting in the input box, unsent. This happens when invisible Unicode characters were stripped from it and the cleaned text would start with `/`, in which case you review it and send it. For any other cleaned text, a notice about the removal appears and the prompt goes out. Both outcomes describe how Claude Code treats invisible characters in command-line prompts, the kind given as an argument in `claude "fix the login bug"`.